**Questions and answers on request rules and tunnel deadlines in Anthropic Sandbox Runtime (srt)**

*What counts as a read in srt's network request rules?*
Only a `GET` or `HEAD` request without a body. Every other request is a write. The rule lists borrow their names and their style from srt's filesystem lists.

*Does a host in `allowWrite` need an `allowRead` entry as well?*
No. A write returns an answer, so `allowWrite` covers reads. For the same reason, `askRead` and `denyRead` cover writes.

*What shapes can an entry in `denyWrite` take?*
It can be a plain string such as `"git.example.com/admin"`, or an object with `path`, `unless` and `reason`. The README's example blocks pushes outside one organisation's path with this object, in a configuration that also sets `"tlsTerminate": {}`:

```json
{
  "path": "git.example.com/**/git-receive-pack",
  "unless": ["git.example.com/my-org"],
  "reason": "Push to my-org only"
}
```

*With TLS termination on, what happens to a client that never finishes its handshake?*
TLS termination, the experimental mode in which srt decrypts HTTPS CONNECT tunnels in-process, has a deadline: `network.tlsTerminate.handshakeTimeoutMs`. It is an integer from 100 to 600000 with a default of 10000, counted in milliseconds from the CONNECT. A tunnel that misses it is closed and its slot is freed. The same happens to a CONNECT whose client sends nothing.

*Can that deadline cut off an established connection?*
It cannot. Once a tunnel is past its handshake, this setting never times it out.

*Can the deadline be changed while srt is running?*
Yes. Both `handshakeTimeoutMs` and `maxTunnels`, the cap on tunnels terminated at once (default 256), are read at each CONNECT. A call to `updateConfig` therefore changes them for later tunnels.